**CSS pixels on the Zoom meeting canvas**

When a Zoom app lays out elements across the meeting view, the positions it gives are read as CSS pixels, with the meeting canvas as the frame of reference, and scaling for different window sizes is automatic. According to the Layers API reference of the partner-built Zoom plugin in Anthropic's knowledge-work-plugins repository, this is how coordinates behave in the immersive mode of the Zoom Apps SDK Layers API.